**Code review: one `except` block that rewrites the headline score**

This Python loop runs an eval of an app built on the Claude API. `call_app`, `grade` and `append` are the team's own helpers, and a rep is one repetition of a case.

```python
for case, rep in trials:
    try:
        score = grade(case, call_app(case))
    except Exception:
        score = 0
    append("results.jsonl", {"case": case["id"], "rep": rep, "score": score})
```

**Finding 1: conflation.** The harness is the code around the model call, and its central failure mode is recording plumbing artifacts (infra errors, truncated responses, broken tools, retry delays) in the column that holds real model results. Here every exception becomes a zero charged to the model.

**Finding 2: no event is handled by name.** Timeouts, API or rate-limit errors that survive retries, unparseable output, throwing tools and grader failures all need explicit treatment. So does a `max_tokens` cutoff, which this loop never checks for. Changing the fallback to a passing score would corrupt the headline just as badly as the zero does.

**Finding 3: wrong file.** An unscorable attempt appended to `results.jsonl` occupies the `(case, rep)` slot, blocks resume, and reports an infrastructure problem as a model failure.

**Requested change.** Reserve `results.jsonl` for attempts with scorable output, and send the others to the `errors.jsonl` sidecar with a failure class: harness/serving error, timeout, or served-model mismatch. For a timeout:

```python
append("errors.jsonl",
       {"case": case["id"], "rep": rep, "failure_class": "timeout"})
```

The field name `failure_class` is this team's choice.